A consultant wrote a small script that ran after tool calls and rewrote two things before Claude saw them: the user's reply to a question, and the plan Claude produced. In her Cowork cloud sessions the rewritten text stopped having any effect. The script was a PostToolUse hook, a hook that fires after a tool has been used. Claude Code 2.1.321 (November 9, 2026) changed Cowork cloud sessions so that a PostToolUse hook can no longer replace the answer to AskUserQuestion or the plan in ExitPlanMode's result. Claude reads the originals in both cases. Her hook is not broken, but substitution of these two results no longer works in a Cowork cloud session. The answer the person gave and the plan as written are what Claude receives there.